# Questions from a student using Claude on a phone

**Where is the upload control in the mobile apps?**
Tap "+". Claude for Android then offers "Camera," "Photos," or "Files." Claude for iOS offers the same three choices, although some iOS versions show "Add files" in place of "Files."

**I ask about the same course reader every week. Must it go into each new chat?**
No. Claude lets you upload a file either to an individual chat or to the Files section of a project. A file in a project's Files section remains a persistent reference across conversations, which suits material that you return to all term.

**My project shows a capacity bar. What does it measure?**
In a classic project, the bar displays the project's total content limit. You may hit it before you reach the limits on the number of files or on storage. The new version of projects has different limits.

**Would choosing another model give the project more room?**
It would not. A classic project's content limit stays the same regardless of the model you select.

**Is a project capped at Claude's context window?**
On paid plans it usually isn't. Claude automatically searches larger projects, so a project can typically hold more than the context window.

**The reader is a PDF whose printed page numbers differ from what my viewer shows. Which do I cite?**
Give Claude the number from the PDF viewer. If a passage has "45" printed at the bottom but the viewer calls it page 53, ask about page 53.